A help-desk lead notices something odd across two field offices. Staff with recently refreshed laptops cannot install add-ons for Claude on their own, yet a technician on an older machine installed one this morning. Nobody has changed any settings.

Two switches on the Claude for Government Config page govern this: **Let members add plugin marketplaces** and **Let members add their own plugins**. Both are off by default. Both also need Claude Desktop 1.37937.0 or later, and on earlier versions members can add marketplaces and plugins. The first thing to check is therefore the app version on the technician's machine. To make the default apply everywhere, the lead gets every device onto Claude Desktop 1.37937.0 or later. If the agency wants members to add these items themselves, an administrator turns on the matching switch.